`ZoomMtgEmbedded is undefined` is an error in the Zoom Meeting SDK for web. The Zoom plugin's Meeting SDK troubleshooting guide attributes it to loading the SDK from the CDN while calling the Component View API. The CDN provides `ZoomMtg`. To get `ZoomMtgEmbedded`, the guide says to use npm, so an app that relies on the Component View API should obtain the SDK that way.